**Anthropic's proxy carries the traffic, yet you are accountable for it**

Everything that moves between Claude and your private Model Context Protocol (MCP) servers, content and traffic both, counts as your organization's responsibility. Two related obligations come with it: following the deployment guidance that Anthropic publishes, and meeting the applicable acceptable-use policies of third parties such as Cloudflare, whose network the transport runs on. This allocation comes from the shared responsibility model for MCP tunnels on Claude Platform, a feature in research preview.